A fact-checker at a research firm needs to trace each approval date and safety warning in a drug landscape report back to where it came from, including a few numbers drawn from a paid database.

The citation rules in the asset-comps synthesis phase, part of the anthropics/life-sciences GitHub repository, call for inline markdown links in this form:

```markdown
[claim text](source_url)
```

Claude is told to pull `source_url` directly from the research findings and never to fabricate a URL. Key claims get links: efficacy numbers, safety warnings and approval dates. Table cells follow the same practice, with each figure carrying its own link.

Licensed data is handled differently. It is cited by number in the map's Sources list, and the text says that the figure is licensed data. The fact-checker can follow links for public claims and look up numbered entries for the licensed ones.